**Q: Honestly, the attorney checkpoints for non-lawyers in the product-legal plugin feel like boilerplate. What reason does it give for them?**

The cold-start-interview skill, which sets up the product-legal plugin in Anthropic's anthropics/claude-for-legal repository, addresses that reaction directly with "This isn't a disclaimer." It explains non-lawyer mode, in which outputs are framed as research and the plugin pauses before legally consequential steps, as the plugin knowing the difference between two things. One is what it is good at: research, organization and structure. The other is licensed legal judgment about your specific situation, which the skill says a tool can't give you. It adds a cost argument: "A few hours of a lawyer's time at the right moment is usually cheaper than the mistake."